At `/v1/files`, Claude Platform's Files API accepts uploads, keeps them for reuse and returns a `file_id` that later Messages API requests cite in place of the content. This endpoint is the one to which the feature's data handling terms apply. Those terms give it two statuses: "Not eligible" for zero data retention (ZDR) and "Not eligible" for HIPAA. The ZDR status carries one detail, which is that files are retained until they are explicitly deleted or reach their configured expiration.